Two environments need a check before a project calls Claude via Google Vertex AI from TypeScript or JavaScript: React Native, and Jest configured with `"jsdom"`. Neither one is currently supported by the `@anthropic-ai/vertex-sdk` library. For tests, the supported setup is the `"node"` environment on Jest 28 or greater. The way to register interest in further runtime environments is through GitHub, by upvoting an issue or opening a new one.